An online tutoring company is rebranding its essay feedback product. While updating the grading instructions uploaded for Claude, a developer plans to change the bundle's label from `essay-feedback` to `writing-coach` in the same release.

The label has to stay as it is. The bundle is a custom Agent Skill on the Claude API, and its `SKILL.md` file declares a `name` in YAML frontmatter. When a new version of a custom Skill is created, the `name` in that version's `SKILL.md` must match the Skill's existing name. The updated file therefore keeps its original value:

```yaml
---
name: essay-feedback
description: Gives structured feedback on student essays using the tutoring rubric.
---
```

With the name unchanged, the developer uploads the full directory through `client.skills.versions.create()` in the Python SDK, passing the existing `skill_id`.